Preparing a story on regional bus services, a freelance journalist sees three separate jobs ahead. She has to find recent coverage, read the operators' pages, and get timetable details from a site that shows nothing until a route is chosen.

The TinyFish plugin for Claude is built around three core tools, and they line up with those jobs. Web search finds relevant pages and news across the public web, which handles the recent coverage. Fetch reads web pages, which handles the operators' pages. The web agent automates website tasks that static fetching can't reach, which is the category the timetable site falls into, since the page needs interaction before it shows anything. The TinyFish marketplace listing describes these three tools as covering the workflow.